**What to do when one check on a Claude Tag token fails**

Four passing checks out of five are not enough. If a JWT that Claude Tag sends through Federated agent access has a good signature, issuer, audience and expiry but the wrong subject, the verifying service refuses it, and the same holds whichever of those five is the one that fails. The reply leaves the identity token out entirely and stays nonspecific: the service answers with a generic 401.